Asking "which group's work needs write access every week?" about a ticket tracker or a wiki helps an administrator separate the teams for which Claude should change data from the teams for which Claude should only see it. The answer shapes who receives the connected application and whether each of its tools stays read-only or becomes read-write. It comes down to weighing risk. In Claude Enterprise, this is the decision on connector scoping and access depth, and it is made once for every connector, meaning every application that Claude is allowed to reach.